An estimator at a make-to-order fabricator works between a business system that consultants tailored heavily and a CAD program, and he asks what to expect when both are hooked up. If they are Oracle NetSuite and Autodesk Fusion, the known-systems registry of the Claude for Manufacturing plugin rates both Tier 1 (supported) on its access tiers, with a caution for each.

Oracle NetSuite is reached through a vendor-native MCP (Model Context Protocol) server that can read and write. NetSuite is heavily customized per account, so custom fields should be expected. Autodesk Fusion is a first-party integration that works with the desktop app only. The setup is in that desktop app under *Preferences → General → API*, where **Fusion MCP Server** is enabled; it runs locally and needs Fusion open with a document.